Getting the actual bytes of a file referenced in chat messages requires the `/content` endpoint of Anthropic's Compliance API, titled "Download file content". Without that suffix, the GET request is "Get file metadata" and returns metadata only. Erasing the file is done with "Delete file", which is permanent, destructive and impossible to undo. The file is identified by `{claude_file_id}` in each case:

```http
GET /v1/compliance/apps/chats/files/{claude_file_id}/content
GET /v1/compliance/apps/chats/files/{claude_file_id}
DELETE /v1/compliance/apps/chats/files/{claude_file_id}
```